**Planning question: we want both the web console and command-line login on our self-hosted Claude Managed Agents server. I've budgeted two registrations in Okta, one for each. Correct?**

One registration covers both. The console that runs on your self-hosted server signs people in through the same identity provider application that you register for terminal login. That application is the native ("public") one whose client ID goes into the issuer entry as `login_client_id`, and which developers use when they run `cma-server-admin login`.

Registering the application doesn't complete the job for the console, though. The console has a sign-in setup of its own that you still have to finish. Plan it in this order: register the shared application, add it to the issuer entry, restart your servers, and then complete the console's sign-in setup.